**sec-default at `tool.judge`**

sec-default is a mod built into Claude Code that keeps an organization's policy out of reach of the plugins a person installs, which run in the `user` tier. On the `tool.judge` event its rule is short: a person's plugin only tightens the verdict. One exception exists. If the plugin made the call itself, its allow of that call is accepted. For any other call, a user-tier plugin may make the verdict stricter but has no way to loosen it at this event.